Anthropic's pptx skill, which holds Claude's PowerPoint instructions in the anthropics/skills repository, suggests three ways to display data on a slide. Large stat callouts show big numbers at 60-72pt with small labels below them. Comparison columns set out before/after, pros/cons or side-by-side options. A timeline or process flow presents numbered steps and arrows. The skill lists these among the design ideas to consider for each slide.